Nadia is the only developer at a three-person travel startup. She has two weeks to ship an MCP server that users sign in to, she has never built a login system, and she doesn't much care where the server runs.

Her situation is the one for which the auth reference of the `build-mcp-server` skill, in Anthropic's mcp-server-dev plugin, points to hosting providers. It says several MCP-focused providers have built-in support for DCR (Dynamic Client Registration) and CIMD (Client ID Metadata Document), two ways an MCP host identifies itself in OAuth. These providers handle the OAuth plumbing and run the authorization server, while the developer implements the tool logic.

When the user has no strong hosting preferences, the reference calls this usually the fastest path to a working OAuth-protected server. It also says to check the providers' docs for current capabilities, so Nadia reads those before choosing one.